A video editor at a production studio on a Claude Team plan renames hundreds of clips by hand after each shoot. He built a renaming tool with Claude, installed it as an app, and wants it to work through his folders without checking with him each time.

That depends on Full access to the computer, an organization setting in the beta for installing artifacts as apps. It lets installed apps ask to run programs and to read, change, or delete files without asking each time. It is off by default on both Team and Enterprise plans.

The studio's Owner can turn it on in Organization settings > Artifacts, where Install as app must also be on, because Full access to the computer requires it. The change takes up to about an hour. K-12 organizations can't turn this setting on, and neither can organizations with HIPAA-ready configurations or a hybrid deployment.